How can customers cover the cost of the Claude usage inside a developer's product? Adding Claude account login doesn't accomplish it, because approving a request in signing in with Claude (beta) neither lets the app bill the user nor lets it use Claude on the user's behalf. The developer needs a different feature for customer payment, and its name is Linked billing.